Sprouts Data Intelligence is a listing in the Claude marketplace on claude.com. It gives access to the B2B (business-to-business) prospect database of Sprouts.ai, and users reach that database through natural language queries, meaning requests written in ordinary words. The listing carries the tagline "From query to qualified lead in seconds." and offers an "Add to Claude" link.